**Briefing: human presence in the launch-your-agent example agents**

Anthropic's launch-your-agent skill for Claude Code helps founders build on Claude Managed Agents, and its examples bank (collected 2026-06-14) contains patterns with very different roles for a person.

**A person approves.** "Ops responder with approval" starts from an alert or event. It investigates and drafts the fix or PR, then halts until a human approves. The sre_incident_responder cookbook is its basis. The bank's suggested extensions are always_ask gates, custom tools that reach the founder's backend, and a connection to the founder's alerting webhook.

**Nobody is present.** "Recurring compliance / digest scan" is a sweep on a schedule that runs and files its report unattended. A weekly compliance scan, a nightly data sync and a daily digest are the named cases, taken from the scheduled-deployments docs and the launch blog. Extensions are outcome grading per run, webhook notifications and a limited-networking allowlist.

**Similar ideas that stay off the menu.** Both archetypes above trace to official material, so the skill may offer them. Five other ideas sit in a backlog because they are not yet validated against an official example, and the skill should not list them in the interview menu. Inbox triage is one: it buckets emails and drafts replies but never sends them. Competitive / market watch, a weekly cited digest of competitor changes, resembles the recurring scan yet remains unvalidated. The other three are a support-ticket / review summarizer (cluster by root cause, top-3 fixes), research-to-brief (one question becomes a decision-ready brief with sources), and an investor update drafter (monthly metrics plus notes become an update draft).